Aisha was named channel manager for her team's machine-learning channel on the Enterprise plan. She has already set the channel's default model and repositories, and now she wants Claude's Slack sessions to come with a particular runtime installed. She can't change that from her side.

What she needs is an environment, and it is outside her role. In Claude Tag, an environment is an organization-shared cloud environment that is created once and then chosen on a scope. A scope is a channel, a workspace, or the **Slack** page that stands for the whole organization. Both steps, creating the environment and choosing it, take an Owner, and a channel manager can't change a channel's environment. Aisha should send an Owner the details of the runtime she needs and ask them to create the environment and pick it on her channel.